**`session_thread_id` and `agent_name` across lifecycle events**

`session_thread_id` and `agent_name` identify the thread in each lifecycle event that the Claude Managed Agents (beta) session stream emits for a multiagent session, where every agent runs in its own thread. Five events carry the pair:

- `session.thread_created`
- `session.thread_status_running`
- `session.thread_status_idle`
- `session.thread_status_rescheduled`
- `session.thread_status_terminated`

The first announces a new thread, and the other four report status changes.